**Roadmap review: four tickets that touch a Claude product's promptable classification**

These review notes cover planned changes to products built on Claude Platform. Each product is an offering classified as promptable or non-promptable according to what its end customers (the people using the product) can do. Small product decisions can change that classification, so every ticket was checked for it.

**Ticket 1: "Let the help bot handle off-topic requests."** Today the support assistant answers only from our help content and declines everything else, which makes it non-promptable. The ticket would let end customers also have it write code or an essay. With that change, the support assistant becomes promptable.

**Ticket 2: "Show Claude's reply next to search results."** The shopping assistant accepts a description in the shopper's own words and returns matching catalog listings. It is non-promptable because of limited output. Returning Claude's unrestricted replies alongside those listings would make it promptable, even though the listings remain on screen.

**Ticket 3: "Honor notes inside uploaded files."** The document summarizer currently summarizes whatever the end customer links to and does nothing else, so it is non-promptable. If an end customer can put instructions in the file and Claude follows them, the summarizer is promptable. The same holds for instructions placed in a podcast episode.

**Ticket 4: "Skip the review, since support bots are listed as non-promptable."** Rejected. Claude Platform's examples describe typical versions of each product, and ours might work differently. A product name such as "support assistant" appears under both classifications, depending on what end customers can do with it. Each release that changes those abilities is classified again on its actual behavior.